# The life of three random values in one Claude sign-in

Follow `state`, `nonce`, and the code verifier through Sign in with Claude (beta), and the five back-end steps fall into place.

**Creation.** All three are generated at the click on the sign-in button, and every click gets new ones. In Python, with `authlib` installed:

```python
import secrets

from authlib.oauth2.rfc7636 import create_s256_code_challenge

state = secrets.token_urlsafe(32)
nonce = secrets.token_urlsafe(32)
code_verifier = secrets.token_urlsafe(64)
code_challenge = create_s256_code_challenge(code_verifier)
```

The verifier belongs to Proof Key for Code Exchange (PKCE), and the challenge is its `S256` hash.

**Storage.** The back end keeps the values with the user's browser session. A cookie links them to the browser, and that cookie has to come along when `auth.claude.com` redirects the user back. It therefore needs `SameSite=Lax`. Giving it a cookie of its own lets the main session cookie remain `Strict`.

**Use.**

| Step | Back-end action | Value involved |
|---|---|---|
| 1 | Redirect the browser to `auth.claude.com` with a 302 | `state`, `nonce`, and the code challenge go in the URL |
| 2 | Check `state` and `iss` on the callback | `state` |
| 3 | Send the code to `auth.claude.com` and receive the ID token | Code verifier |
| 4 | Validate the ID token | `nonce` |
| 5 | Create or link the account | None of the three |

The verifier waits in the session until Step 3, because it stays out of the URL that Step 1 builds. The next click starts the five steps again with three different values.